A news publisher runs two installs of the software that connects Claude to its editorial system. The team's home-made update checklist starts with editing the configuration files. For an MCP tunnel in Claude Enterprise that order is backwards: no file should change until the new release passes verification.

The normal upgrade, for tunnels on release 3.0.0 or later, has five steps in this order:

1. Verify the release.
2. Rebuild any images that the team built itself.
3. Prepare the new release, with Helm or Docker Compose.
4. Apply the change.
5. Test the tunnel with a tool call.

These steps apply to each install of the tunnel stack, so the publisher runs through the whole list twice, once per install.